**I always assumed the Claude Agent SDK was a thin wrapper around an API, with nothing much built in. If I move my OpenAI Agents SDK app over, do I have to build file tools and permissions myself?**

No. The Claude Agent SDK runs on the same runtime as Claude Code, so an app ported from the OpenAI Agents SDK inherits what that runtime already has:

- The built-in `Read`, `Edit`, `Bash` and `Grep` tools.
- A layered permission system that gates what the agent can touch.
- Automatic prompt caching.
- Direct access to the event stream, which you can use to stream progress or to intercept a run while it is in progress.

Your own custom tools still need porting, but those four capabilities come with the SDK.